**The macOS login keychain and plugin server sign-ins in Claude Desktop on 3P**

The macOS login keychain keeps a Claude Desktop on third-party (3P) user's sign-ins to plugin servers when those sign-ins were made outside **Code**. Deleting the application-data directory doesn't remove them. During a full reset there are two ways to end these sign-ins: have the user disconnect each server before the directory is deleted, or revoke the sign-ins at the server's authorization server.